**Talking to Claude without holding a button**

In a quiet room, a user of Claude's voice mode can just begin talking: Claude keeps listening throughout and answers once the thought is complete. Pausing naturally mid-sentence is meant to be safe, so people can speak at their own pace. Should Claude jump in too early, resuming speech makes it stop and listen again. This behavior is hands-free mode, the default of the two ways to talk in voice mode, and quiet surroundings suit it best.